"Can I describe my completion check in plain language instead of writing a shell script?" asks a product designer who prototypes with Claude Code.

She can. Hooks, the automatic actions Claude Code triggers on session events, often use `"type": "command"` to run a shell command, but a hook can also use `"type": "prompt"` with a `"prompt"` field. The claude.com article "Claude Code power user customization: How to configure hooks" (December 11, 2025) shows this on the Stop event, which fires when Claude finishes responding:

```json
{
  "hooks": {
    "Stop": [
      {
        "hooks": [
          {
            "type": "prompt",
            "prompt": "Review whether the task is complete. If all requirements are met, respond with 'complete'. If work remains, respond with 'continue' and specify what still needs to be done."
          }
        ]
      }
    ]
  }
}
```

The prompt asks for one of two answers, 'complete' or 'continue', and in the second case for a statement of the remaining work.